At Kwame's company, application accounts normally get permission only to read and write rows, and the database team creates tables by hand from scripts. He asks the engineer deploying the Claude apps gateway, which developers sign in to from Claude Code, to send over its table scripts.

No scripts need to be run by hand. The gateway applies its own schema migrations at boot and on every upgrade, creating its data tables plus a `_migrations` table. Its Postgres role therefore needs rights to create and alter tables, both at first start and for later versions.

Kwame doesn't want that grant to reach other applications' tables. He points the gateway at a database or schema dedicated to it, which keeps the create and alter rights limited to the gateway's own tables.